`stale` is the one incident state that the Claude on-call agent reports on its own in Anthropic's oncall-kit, in channels that run the lifecycle sweep, a scheduled check of open incidents. It is a nudge to close the incident or post an update, never a closure. The flag means Claude found three independent signs of abandonment: the thread quiet past the policy window, nothing naming the incident in the alert feed, and the symptom absent from the latest finished run. Every flag carries its evidence one-liner, so disputing it is cheap.